# Code review: a setup script that installs a Claude Code plugin

The submitted script:

```bash
claude plugin install formatter@my-marketplace | grep -q "Successfully installed"
```

**Comment 1: the text match is fragile.** The word `Successfully` appears only when stdout or stderr isn't a terminal. It is present in this pipe, but someone running the bare command in a terminal sees `Installed plugin:` instead. The match also fails on a harmless rerun. A plugin already installed at that scope produces a message of the form `Plugin "formatter@my-marketplace" is already installed (scope: project)` and exits `0`, yet `grep` would report failure.

**Comment 2: use `--json`.** This flag exists for scripts. It replaces the human-readable message with one JSON object on the last line of stdout. Parse only that line, because a command declared by the marketplace is printed ahead of it.

```bash
claude plugin install formatter@my-marketplace --json | tail -n 1
```

**Comment 3: piping removes the TTY.** Some plugins need a displayed install command confirmed first. If stdin or stdout isn't a TTY (an interactive terminal) and neither `-y` nor `--accept-command` is given, Claude Code refuses the install, states that the command was only displayed, and exits `1`.

**Comment 4: accept the command by its hash.** On Claude Code v2.1.271 or later, `--accept-command <sha256>` accepts the displayed command whose `sha256` an earlier `--json` run reported in `shownCommand`. It stands in for `-y`, and the two flags can't be combined.

```bash
claude plugin install formatter@my-marketplace --accept-command <sha256> --json
```

**Verdict.** Changes requested: drop the `grep`, and rely on the exit code or the JSON result.